**Turning off auto-compaction and idle compaction for one Claude Code session**

Claude Code offers a per-session way to stop idle compaction, the summarizing of a long conversation while you're away, without changing the `idleCompaction` key in a settings file. The override also switches off auto-compaction for that session, so use it when you want both off. It is the environment variable `DISABLE_AUTO_COMPACT`.